Claude Code connects with the command line tools that power development, Anthropic says, naming four areas: deployment, databases, monitoring, and version control. Anthropic frames this as enhancing a developer's existing stack rather than adding another interface to juggle. The premise on its product page is that the terminal is where real work happens.